"Are people still reading our emails the way they did at the start of term?" The director of a language school puts that question to her assistant, Mei, who runs the school's mailings in ActiveCampaign.

Mei can turn to `reporting-analyst`, which is included in the ActiveCampaign plugin for Claude. It analyzes four things: campaign performance, automation results, email metrics and engagement trends. The plugin's listing says that it is for times when a user asks how campaigns performed, wants reports, or asks about marketing analytics.

The director's question is about an engagement trend. A follow-up on how the enrollment campaign performed, or on the results of an automated reminder series, would also fall to `reporting-analyst`, as would a request for a report.